**Q: As a developer I hate being forced onto new tooling. Why did TELUS go with Claude, and did its engineers have to change how they worked?**

They did not have to give up their tools, and that was part of the reason for the choice. Anthropic's customer story says Claude appealed to TELUS for two things: seamless integration into existing workflows and strong instruction-following capabilities. Developers could use Claude within tools they already preferred, such as GitHub Copilot, Cline and VS Code.

Justin Watts, Distinguished Engineer at TELUS, explained the reasoning: "Developers don't want to abandon the tools they already love and switch to something completely new. Claude enhances these existing tools, making them more powerful without disrupting the creative process."